**Word, wildcard and alternation in regex tool search**

Regex tool search (`tool_search_tool_regex_20251119` in the Claude API, for Claude 4.5 and later models) has Claude write case-insensitive Python `re.search()` patterns of up to 200 characters against the tool catalog. Three common forms are:

```text
weather
get_.*_data
database.*query|query.*database
```

The first is a plain word and hits any tool name or description containing "weather". The second uses a wildcard, so `get_user_data` and `get_weather_data` both match. The third is an alternation that succeeds whether "database" or "query" comes first.